`host.name` and `host.id`, the OpenTelemetry attributes that Claude Code v2.1.326 or later adds with `OTEL_RESOURCE_INCLUDE_HOST=1`, describe the machine Claude Code itself runs on. For a session inside a container, `host.name` is therefore the container's own host name rather than the name of the machine running the container. To name that outer machine, declare the name yourself in `OTEL_RESOURCE_ATTRIBUTES`.